**Obsidian Security and the Claude Compliance API**

Obsidian Security extracts posture and activity from the Claude Compliance API and from 200+ other applications. It normalizes that data, and enterprise customers use it for continuous governance, drift detection, and identifying and investigating potential threats. The Claude Compliance API is Anthropic's way of letting security and compliance platforms monitor Claude activity, and it is available to Claude Enterprise plans and Claude Platform customers.